An indie game studio uses the Claude API to draft dialogue for side characters. Its tools programmer has a saved sign-in called `other-ws` in the `ant` CLI, Claude Platform's command-line tool, and one stored setting is out of date. His plan is to wipe everything with `ant auth logout --all` and start over, which would clear every profile, including its organization and workspace.

A profile is the name under which the CLI stores a sign-in, and a single setting on it can be edited with `ant profile set`. The form is `ant profile set <key> <value> --profile <name>`: the key first, then the new value, then the profile to change.

```bash
ant profile set workspace_id wrkspc_01... --profile other-ws
```

This example records a new target workspace. Credentials issued earlier aren't rebound by that change, so he follows it with `ant auth login --profile other-ws`.